A build engineer wants a nightly script to have Claude fix lint errors in a repository. The company reaches Claude through Google Cloud's Agent Platform, and nobody will be awake to approve tool calls.

Auto mode in Claude Code fits this job: a classifier model reviews actions before they run and blocks risky ones. On Amazon Bedrock, Google Cloud's Agent Platform, Microsoft Foundry, or a Claude apps gateway, a `claude -p` run starts in auto mode with a flag:

```bash
claude -p "Fix the lint errors" --permission-mode auto
```

Should she rewrite the job with the Agent SDK, the equivalent is `permissionMode: "auto"` in TypeScript or `permission_mode="auto"` in Python. The model must support auto mode: Claude Opus 4.6 or later, Sonnet 4.6 or later, Haiku 5.5, or a Fable model. Auto mode does not replace review on sensitive operations.